# Troubleshooting: data missing from messages and hook inputs (TypeScript Agent SDK)

The SDK version tracks the Claude Code version that it bundles, so a Claude Code requirement such as v2.1.196 needs the SDK release with the same patch number or later.

**Messages from teammates, subagents or other sessions never appear on the stream.**
These peer messages are streamed only when the `extraArgs` option is `{ "replay-user-messages": null }`. With it, they come through as replayed user messages that have an `origin` and text in `message.content`. Without it, you see the `origin` solely on the result of a turn that a peer message started.

**A peer message shows a sender and no text.**
The usual rendering uses the origin's `name` and `body`, but `body` may be absent. When it is, display the message text itself as plain text, tags and notes included.

**Only the first of several peer messages is displayed.**
Check the Claude Code version. Before v2.1.299, a merged turn's `body` contains the first message alone. On those versions, render the plain message text for all peer messages.

**`prompt_id` is undefined in a hook callback.**
There are two causes. The field requires Claude Code v2.1.196 or later, and it stays absent until the first user input. Once present, it is a UUID for the user prompt being processed, equal to the `prompt.id` attribute on OpenTelemetry events.

**`mcp_server` is undefined in a tool hook.**
This field, of type `McpServerProvenance`, is present when the tool comes from an MCP (Model Context Protocol) server, and it needs Agent SDK v0.3.274 or later. Confirm the event as well: the inputs that carry it are `PreToolUse`, `PostToolUse`, `PostToolUseFailure`, `PermissionRequest` and `PermissionDenied`.